**Q: I have a Claude Pro account on my work email. My company is turning on SSO, and I'm not on the list of people getting added. Am I locked out?**

Not necessarily, because it depends on one setting. After a Claude organization enables single sign-on (SSO), people with existing Free, Pro, Team, Max or Ultra accounts on the verified company domain who aren't added to the SSO application can still get in with the "Continue with email" option. That holds only while "Require SSO for Claude" is not enabled. Ask your admin whether they plan to turn it on. If they do, your Pro account becomes inaccessible, although it isn't deleted, so save or export your conversation history before the change.